PIAs from a privacy practice and AI impact assessments often cover the same ground, so a single use case can need both. Claude can flag such cases once a company's privacy plugin and its AI governance plugin are both calibrated. Users hear this at the end of setup, provided a privacy plugin is configured, because the cold-start-interview skill of the ai-governance-legal plugin in anthropics/claude-for-legal directs Claude to mention it.